A Chicago moving company's developer tries to create a quote-estimating agent on AWS with a model name copied from another guide and a location setting borrowed from the Claude API. The team wants the model to run in the US.

A new agent in Claude Managed Agents on Amazon Bedrock (beta) needs two things. Its `model` must be the inference profile ID of a Claude model, such as `us.anthropic.claude-sonnet-5-5` in a US region. Its `execution_identity`, which Amazon Bedrock requires, names the IAM role that the agent's sessions run as, unless a session names another role.

The location setting has to go, because the inference geo setting isn't available there. The ID's prefix, such as `us.`, `eu.` or `global.`, determines where the model runs, so `us.` meets the team's goal.